During a cleanup, a podcast-hosting team removed the `public` modifier from the fields of its Java `ShowNotes` class. The next build of the Claude request stopped with a validation error, although the fields were all still there.

For structured outputs, the Claude Java SDK derives a JSON schema from the class, and each class must contribute at least one property. Non-`public` members are excluded by default, so this class now yielded none. The same error arises when:

* the class has no fields or getter methods
* every `public` member carries `@JsonIgnore`
* every non-`public` member lacks `@JsonProperty`
* a field has a `Map` type, which gives an empty `"properties"` field

The team can restore `public`, add `public` getters, or opt the fields in:

```java
static class ShowNotes {
    @JsonProperty
    String summary;

    @JsonProperty
    String guestName;
}
```

`outputConfig(ShowNotes.class)` then finds two properties, `summary` and `guestName`.